A mouse action can press keys. In a driver for the Anthropic TypeScript SDK's beta computer toolset, a method such as `left_click` receives `input.text` next to the coordinate and typically hands both to the backend. The same holds for scrolls and drags, and any key can be pressed that way. This route stays open even after `type`, `key` and `hold_key` are disabled, so the `confirm` callback, which approves calls before they run, should question clicks, scrolls and drags that carry `text`.

```ts
// inside a BetaAbstractComputerToolset20260801 subclass
protected override async left_click(ctx: BetaToolsetCallContext, input: BetaComputerLeftClickInput) {
  await this.backend.click(input.coordinate, input.text);
}
```